Priya runs developer tooling at a logistics firm, and her script that lists plugin activity always stops at the hundredth row, although the company uses far more plugins than that. The script calls the Claude API's beta Get Plugin Usage endpoint, `GET /v1/organizations/analytics/plugins`, and reads only the first response.

That response has two parts. `data` is an array of `BetaAnalyticsPluginActivity` rows, and `next_page` is an opaque cursor for the following page. The default page size is 100. Priya should pass the cursor back in the `page` query parameter and repeat until `next_page` comes back null, which means no results remain. The `anthropic-version` header is optional, and the API key needs the `read:analytics` scope.

```bash
curl "https://api.anthropic.com/v1/organizations/analytics/plugins?page=$NEXT_PAGE" \
    -H 'anthropic-version: 2026-10-21' \
    -H "Authorization: Bearer $ANTHROPIC_API_KEY"
```